Being lenient with unfamiliar input is the house style at a print-on-demand shop, so its reader for raw log records of Anthropic's access falls back to the newest known layout whenever the first byte looks strange. For the Access Transparency transparency log (beta) on Claude Platform, that fallback is unsafe. New fields, new event types and rule changes ship under a new leaf version byte, so an unrecognized byte can signal rules that the code does not implement.

Code reading leaf entries, for instance from an entry bundle (the Compliance API's batch of consecutive leaves), must reject an unknown version byte. It must also reject any leaf whose `type` is not one of the two Access Transparency types. A Python reader that knows `0x01` and `0x02` checks both:

```python
import json

if entry[0] not in (0x01, 0x02):
    raise ValueError("unknown leaf version")
leaf = json.loads(entry[1:])
if leaf["type"] not in ("anthropic_access", "cmek_preserve"):
    raise ValueError("unexpected leaf type")
```